A publishing house uses Claude Platform for a blurb writer, an index builder and a style checker, each in its own workspace, and Anthropic stores none of their prompts or responses. The index builder's developer wants to use the company's own encryption key. Her colleagues worry that this would change how all three tools are handled.

Only her workspace has to change. The publisher is a legacy zero data retention (Legacy ZDR) organization, and such an organization can use customer-managed encryption keys (CMEK) in a workspace that it switches to Standard data retention (30 days). The switch is needed because CMEK and Legacy ZDR can't share a workspace on Claude Platform. The blurb writer and the style checker keep Legacy ZDR.

After the key is attached, retention can't be turned off in the index builder's workspace. Going back means creating a new workspace and moving its traffic there.